**How long a retired encryption key must stay usable**

An encryption key does not stop being the customer's responsibility at the moment a region retires it. For Claude on Google Cloud's Agent Platform, the key has to remain usable until the time given in `expires_at`. The Claude API's beta Google-managed data controls represent a key in this retired state with the object `BetaGoogleManagedRetiredKey`.